**The demo applications in `claude-agent-sdk-demos`**

The `claude-agent-sdk-demos` repository on GitHub collects applications built with the Claude Agent SDK. They are demos for local development, and their range runs from an email client to a multi-agent research system. The intended way to use the repository is to compare the demos with the project at hand and clone the one whose shape matches what is being built.